**Q: I thought files and batches created through the Claude API went into one shared pool for the whole organization. True?**

No. In a Claude Console organization, they are kept by workspace. A workspace is a division of the organization: there is always a default one, and you can add others, such as one per team or environment.

Each request to Claude runs in exactly one workspace, and the files and batches that the request creates stay in that workspace. Suppose you have workspaces named development and production. A batch created by a request running in development remains in development. If you're hunting for a file or batch, start by asking which workspace the request that created it ran in.